A travel startup builds itineraries through seven hand-wired Claude API calls, a design carried over from an older model. Nobody reads the in-between results except one: an agent at the company approves the shortlist of cities before any schedule is written. The developer wonders how many calls are still needed.

Splitting a task into sequential API calls is called explicit prompt chaining. With adaptive thinking and subagent orchestration, Claude's latest models, such as Claude Opus 4.6, handle most multistep reasoning internally. Chaining remains useful in two cases: when intermediate outputs must be inspected, and when a specific pipeline structure must be enforced. The shortlist approval is the first case, so that boundary stays a separate call. Steps that nobody inspects and that no pipeline rule requires can be left to Claude within a single request.